A bike rental company's support agent handles a rider who was charged for a broken e-bike. It asks the shift lead to approve a refund and carries on with the case. The shift lead is outside fixing a dock and hasn't seen the request.

If the agent runs on Claude Managed Agents (beta, header `managed-agents-2026-04-01`) with async tools, it calls tools from scripts and keeps working while the approval call waits. Unless something else holds the refund back, the money can go out before the shift lead answers, because only code that needs the waiting call's result has to wait.

To close the gap, the developer puts the approval on the refund itself. She sets `always_ask` on the tool that performs it, or has her own refund code check for an approval before paying. That record should be filled from the shift lead, never from anything that the agent sends.